**Q: I'm new to this setup. My Code session seems to begin starting, then Claude Desktop on 3P shows "Your organization's launcher started a different Claude Code version". What happened?**

Your organization starts Claude Code through its own program, called a corporate launcher. That launcher ran a version of Claude Code that was able to start but that Claude Desktop on 3P doesn't accept. Claude Desktop stopped that process and showed the card `Your organization's launcher started a different Claude Code version`.

Sending another message brings back the same card, so the launcher needs attention from whoever manages it. The card's details name the accepted version or versions, which is useful to pass along. The launcher should run the Claude Code engine at the path Claude Desktop passes to it.